A matching hand count is the sign that a Claude-built analysis of your screening data is dependable. Say you pick the success rate behind your strongest hiring signal, tally it from the raw rows of your export, and land on the same value the workbook shows. That agreement is enough to rely on the other figures in the same tab, the signal audit that Claude Opus 5.5 creates to show which criteria actually predict success.